**Session logging and agent training for Zoom Cobrowse**

Session logging and agent training are two best practices that the Zoom plugin's customer support co-browsing guide recommends for Zoom Cobrowse, where support agents view and annotate a customer's browser. Session logging means tracking all sessions for compliance and logging agent actions for quality assurance. Agent training means teaching agents the privacy controls and establishing best practices for annotations, the pen, rectangle and pointer tools that agents use to guide customers visually.